**Q: I assumed the Vertex AI course on Claude Academy has just one test at the very end. Is that right? And is there anything to show for finishing?**

There is more than one test. "Claude with Google Cloud's Vertex AI" on Claude Academy contains 9 quizzes. Each of the eight topic modules ends with its own quiz: accessing Claude with the API, prompt evaluation, prompt engineering techniques, tool use with Claude, Retrieval Augmented Generation, features of Claude, Model Context Protocol, and agents and workflows. The remaining quiz is the final assessment quiz, which sits in a module of its own called Final assessment. After that, the course outline lists a completion badge as its last item.